**We're about to start our first AI agent project. Where does Anthropic suggest beginning?**

Anthropic's guide "Building effective AI agents" recommends three things for the best results. Start with single agents to prove ROI (return on investment). Build observable systems from day one, meaning systems whose behavior you can see and measure. Then evolve the architecture based on what the data tells you. The guide calls this a measured approach, and it claims that organizations taking it "consistently outperform those that over-engineer right out of the gate." For a first project, that means one agent with observability in place from the beginning, and architectural changes that follow the data you collect.